**Q: I'm new to this and noticed a skill called "techpool" in the Techpool plugin. My guess is that it's meant for things like questions about technicians' hours or service reports. Have I got that right?**

You have. The `techpool` skill, which comes with the Techpool plugin in the Claude marketplace, is for working in a company's Techpool account, where field service operations are handled, and it does that work through the Techpool MCP server. Its description says to use it when the user asks about field work reports or service reports, timesheets and hours, or technicians, among other topics. A question about a technician's hours or about a service report therefore matches the uses that the skill's description names.